CI logs and pull-request comments can end up carrying an agent's system prompt or other values from your configuration for the Anthropic Terraform provider, which is in beta. A value stays out of view if it's marked as sensitive or passed through a write-only argument, which Terraform never stores in state or plans. Other values surface there because those channels reproduce Terraform's plan output, which shows the same values that state holds.